Two products share one engineer at a gardening startup. The advice chat keeps filling up because customers talk all season. The stock-checking agent has a narrower problem: old lookup results pile up long after they were useful. He asks whether one fix serves both.

Claude Platform has a feature for each. Conversations that regularly approach the context window limit call for server-side compaction, which automatically summarizes earlier parts on the server so that the exchange can continue. It is in beta for Claude 4.6 and later models and Claude Mythos Preview, and it matches the advice chat.

Context editing supplies additional strategies for more specialized needs. Tool result clearing removes old tool results in agentic workflows, which fits the stock-checking agent. Thinking block clearing, the other strategy, manages thinking blocks from earlier turns.